**Q: Our host sets `CLAUDE_CODE_RESTRICT_PERSONAL_CONFIG`. Doesn't that stop mods from touching a user's permissions even if we turn on `allowModsToWriteUserSettings`?**

No. With that option on in Claude Code's `sec-default` mod, a person's mod can set `autoMode`, `permissions`, `hooks` and `env` in the user settings file and remove the person's own deny rules, and this applies even where the host sets `CLAUDE_CODE_RESTRICT_PERSONAL_CONFIG`. Managed values, the ones the organization sets through managed settings, still win. An administrator who wants limits alongside the option has three controls beside it: `allowManagedPermissionRulesOnly`, `allowManagedHooksOnly` and `forceHotReloadPrompt`.